Every automated roundup leaves the CTO of a furniture-visualization app asking whether any of it should alter this quarter's work. The roundup lists links under site names and stops there.

The Field monitor quickstart for Claude Managed Agents prescribes a digest format built around that question. Its prompt tells the agent to form clusters by theme, not by source, and to title each by the claim or shift, as in "inference-time scaling beats more params for reasoning" rather than "5 papers about o-series models". Each cluster then has three parts: a one-paragraph synthesis, the 2-3 strongest sources, and a closing "so what" line. That line says whether the finding changes how a builder should do something today or is lab-only, which is the verdict the CTO has been working out alone.